Over a few months, a freelance game developer's Claude Code plugin grew from two slash commands to six. All of them sit loose in one folder, and he wonders whether it is time to sort them or whether that would be overkill.

The plugin-dev plugin's command-development reference, published in anthropics/claude-plugins-official, gives a threshold: use namespace subdirectories when a plugin has 5 or more commands. A namespace is created by placing command files in a subdirectory of the plugin's `commands/` directory, and its purpose is to group related commands logically.

With six commands, he is past the mark. He could follow the reference's example layout, moving review commands into `commands/review/` and deployment commands into `commands/deploy/`. Each command then appears in `/help` with a label of the form "(plugin:plugin-name:namespace)", which shows the group it belongs to.